Two tickets land with a developer supporting a newspaper's Claude Enterprise organization. The first says to keep prompts from going to any model outside an approved list. The second says to find out what the data desk did with Claude last month. She would like a simple rule for routing tickets like these.

The rule follows the goal. To stop a request before it reaches the model, choose Inference hooks: Anthropic sends each governed prompt to the organization's AI security server, an HTTPS service that returns allow or deny, and a denied request never reaches the model. A model allowlist is one policy such a server can enforce, which settles the first ticket.

To audit what occurred afterward, choose the Compliance API, which retrieves activity, chats, files, projects, session transcripts, and users. The second ticket goes there.